# Desktop 3P fields also govern Claude Code in the terminal

An organization that runs Claude Desktop through its own provider or gateway saves its configuration in the Enterprise Admin Console, under **Organization settings > Desktop 3P**. The console can also manage Claude Code in the terminal and in VS Code. A developer with Claude Code 2.1.336 or later signs in to the organization, and Claude Code applies the console's settings. Claude Code follows some of the Desktop 3P fields, so a value chosen for Claude Desktop users reaches developers too. The first setup step, ahead of turning on sign-in from Claude Code, is therefore to check that each saved value also works for developers, since it can change what they can do or what the organization collects from them.

Four fields show the kind of change to expect.

**Model list**, on the **Connection** page, limits the choice of model. Developers can pick only models that appear on it.

**Allowed egress hosts**, on the **Capabilities** page, puts Claude's shell commands in a sandbox on macOS, Linux, and WSL2 once it is filled in. A package install or any other command that needs an unlisted host fails. The terminal is unaffected when the list has a `*` entry, or when it holds only **Package managers** and **Public web pages (web fetch)**.

**Built-in tool policy**, also on **Capabilities**, makes Claude Code ask the developer before every call that matches an entry set to `ask`. A script that runs `claude -p` has nobody to answer, so the call is refused.

**Block nonessential telemetry**, on the **Telemetry & updates** page, has a side effect when it is on: Claude Code turns off its automatic updates.

These settings don't apply to a developer who doesn't sign in or who signs in with other credentials.